**What a listed telemetry destination shows**

A listed telemetry destination in the Claude API carries identity, configuration and timing details. In the example response, identity appears as `id`, `display_name` and a `type` of `"telemetry_destination"`. Configuration appears as `endpoint_url`, `header_names`, `traces`, `state` (such as `{"type": "enabled"}`) and `workspaces` (such as `{"type": "all"}`). The object also has `delivery_health` plus the timestamps `created_at` and `updated_at`. These objects fill the `data` array returned by the beta List Telemetry Destinations endpoint, `GET /v1/organizations/telemetry_destinations`.